**Matching the effort level to the task**

The `low` value of Claude's `effort` parameter is meant for tasks that are simple or sensitive to speed. On such work it can cut response times and costs significantly. Higher values serve a different kind of job: agentic coding and complex reasoning gain from them. Effort governs the tokens Claude spends responding, and in the Messages API the level is set with `output_config.effort` on models that support it.